Kai's autonomous defense platform has an architecture designed so that its capabilities advance as frontier models advance, according to Anthropic's customer case study on the company. Kai works in cybersecurity, and its platform autonomously investigates, triages and remediates security findings. Claude is the analysis layer, and Kai routes the analysis work across Claude Sonnet and Opus models, applying whichever is best suited to each task.